Ample Computer, a hosting plugin for Claude, lets Claude send email from an app's own address, for example `hello@yourapp.ample.run`. Its marketplace listing marks email as a feature of paid plans. The plugin's seven email tools are:

```
ample_email_disable
ample_email_enable
ample_email_get
ample_email_preview
ample_email_send
ample_email_status
ample_email_template
```